**Q: As I understand it, the Claude for Manufacturing supplier escape chain splits its main metric in two because no single skill covers the whole window. Have I got that?**

Yes. The headline metric of the supplier-escape-to-alternate-source chain in Anthropic's Claude for Manufacturing plugin is time from escape to alternate-source RFQ issued, meaning the span from parts first being placed at or past a customer to the request for quote going out. One skill cannot own it, because root cause analysis sits in the middle of that window and can take days or weeks. The chain therefore measures two segments, and two segments need three timestamps: `escape_detected_at`, `determination_made_at` and `rfq_issued_at`.